**A conversation before moving from a spawn script to the Helm chart**

Two engineers self-host Claude Managed Agents and discuss changing how sandboxes get launched.

**Ravi:** Remind me what we run today.

**Ines:** The sandbox-per-session pattern. Each session gets a fresh sandbox, which can have its own filesystem, resource limits and network controls. We use a spawn script: the `ant` CLI claims work and calls our script, and the script launches the sandbox. That works on any platform.

**Ravi:** And the alternatives?

**Ines:** There are two. The SDK poller puts claiming and launching in our own code. The `cma-sandboxes` Helm chart hands the job to Anthropic's dispatcher, which claims work and starts one pod per session on our Kubernetes cluster.

**Ravi:** What runs inside those pods?

**Ines:** The `ant` CLI worker. Memory stores are supported with the default sync settings. Custom tools aren't supported, so we should check which agents depend on them before we switch.

**Ravi:** Does the chart change the product's status?

**Ines:** No. Managed Agents is in beta on the Claude API and on Claude Platform on AWS, and the beta header is `managed-agents-2026-04-01`.

**Ravi:** What about transcripts? Do they disappear with the sandbox?

**Ines:** They persist until we delete them, because sessions are stateful resources. Managed Agents isn't eligible for Zero Data Retention, or ZDR, apart from self-hosted Managed Agents under Legacy ZDR.

**Ravi:** Then I'll list the agents that use custom tools and we'll decide from there.